`firstname`, `lastname` and `company` are three of the HubSpot contact properties written by the `crm-autopilot` skill in Anthropic's Small Business plugin. The two name properties are set from an email signature or a calendar invite if one is available, and they are left blank if the name is unknown. `company` has slightly different inputs: it is set from the email signature domain or from the calendar organization, again only if available.